**Q: So once I define a calendar tool, Claude talks to my calendar service by itself? I was wondering how it gets access.**

No, your application makes that call. For a tool you define on the Claude API, such as `create_calendar_event`, Claude returns a `tool_use` content block naming the tool and its input, and then waits. Your code runs the tool, for instance by calling your calendar API, and sends the outcome to Claude in a follow-up request as a `tool_result` block.

Because execution happens in your code, you can stub it while learning. In Python, a hardcoded value stands in for the calendar API and keeps the program self-contained:

```python
result = {"event_id": "evt_123", "status": "created"}
```

In a real system, that line becomes the calendar API call.